Appointment Booking for GoHighLevel, a MakeBox plugin in the Claude marketplace, includes eight skills, each a named task with a description of when to use it. In alphabetical order they are `block-time-off`, `book-appointment`, `confirm-visits`, `find-free-times`, `handle-no-shows`, `more-gohighlevel-tools`, `move-or-cancel-appointment` and `show-schedule`. Seven of the eight deal with calendars and appointments, while `more-gohighlevel-tools` covers the other parts of GoHighLevel.